Copying `medium` from a Claude Sonnet 5 configuration into a Claude Sonnet 5.5 request keeps the name of the level but changes the amount of thinking behind it. The cause is effort recalibration on the newer model. Testing the levels afresh on your own evals shows which one suits the workload, and that sweep replaces the inherited value. Prompt text needs less attention during the upgrade, since what worked on Claude Sonnet 5 should continue to perform well without edits.